Could a person who has read only the profile write as the business owner? That is the test Anthropic's Small Business plugin applies to a voice profile, its record of the owner's writing habits. A label such as "friendly and professional" fails, since it fits every business email ever written and gives nothing to imitate. The demand for imitable detail is set out in the plugin's `voice-profile.md`.